Voice memos get two rules in the proposal-builder skill of Anthropic's Small Business plugin. First, Claude is told to treat interruptions and self-corrections as real. If the owner says "call it four units — no, five, there's one on the back roof," the answer is five, and the near miss means the back roof deserves a note. Second, a number that is unclear in the audio is not to be guessed. Claude flags it with its timestamp so that it is confirmed before the proposal goes out.